**Claude Code said `Sandboxing is disabled for the rest of this session` and refused a command. I take it everything after that gets blocked too?**

No, later commands do run, and they run without the sandbox. The message means Bash sandboxing failed to initialize, so Claude Code refused the command Claude tried to run and then turned sandboxing off. Claude's later commands in that session run unsandboxed. Restart Claude Code to retry Bash sandboxing. The blocking behavior you expected is available as a setting: turn on `sandbox.failIfUnavailable`, and the next time Bash sandboxing fails, Claude Code refuses sandboxed commands instead of running them unsandboxed.